The cold-start-interview skill belongs to the law-student plugin in Anthropic's claude-for-legal GitHub repository. It interviews a law student and writes a practice profile, a configuration file describing the student's classes, bar jurisdiction and learning style. Once that profile is written, the skill instructs Claude to close with a note headed "Your practice profile learns." The note's opening claim to the student is that the profile "gets better as you use the plugins."